A freelance developer admits that he forgets to upgrade his tools. His workaround has been a monthly calendar reminder that he usually dismisses. Now he is choosing how to put Claude Code on a new laptop and would rather not add one more item to that reminder.

The native install solves this, and it is also the recommended way to install Claude Code. Native installations update automatically in the background, keeping him on the latest version. Homebrew and WinGet installations behave differently: they do not auto-update and need a manual upgrade command. On macOS, Linux or WSL, the native install is this command:

```bash
curl -fsSL https://claude.ai/install.sh | bash
```

Windows has its own native install commands, one for PowerShell and one for CMD.